**How to get a classroom resource from Diffit through Claude**

Diffit's listing in the Claude marketplace on claude.com lays out a short workflow that begins in Claude and finishes in Diffit. The steps below follow the listing's description.

1. **Decide what the resource should cover.** According to the listing, Diffit supplies quality supplemental resources and differentiation support for any topic, skill or standard, so any of those three can be the basis of a request.
2. **Ask Claude.** The listing's instruction is to "ask Claude for what you need." The request goes to Claude, and Diffit does the generating.
3. **Watch the resource being made.** Diffit generates the resource while you watch, the listing says.
4. **Open it in Diffit to revise it.** Once the resource is open there, you can edit it and add activities.
5. **Get it out of Diffit.** The listing gives two ways to do this: print the resource, or export it to your favorite tool.

The Tools part of the same marketplace page names two tools, `create_resource` and `get_resource_status`. The listing's written workflow does not mention either tool name, and it presents the user's first action as a request made to Claude.